**`model` in the Create Agent response on Amazon Bedrock**

`model` tells which model a Claude Managed Agents agent on Amazon Bedrock (beta) uses, and Create Agent (`POST /anthropic/v1/agents`) returns it as an object. In a sample exchange the request sends the plain string `"us.anthropic.claude-sonnet-5-5"`, yet the response carries `id`, `effort`, `inference_geo` and `speed`. The values shown here are sample values.

```json
"model": {
  "id": "us.anthropic.claude-sonnet-5-5",
  "effort": {"type": "low"},
  "inference_geo": "inference_geo",
  "speed": "standard"
}
```